**Using a gcloud access token to change a vault**

The output of `gcloud auth application-default print-access-token` can authenticate an update to a Claude Managed Agents vault, the beta object that stores credentials for agents during sessions. Anthropic's curl example sends the token along with the version and beta headers:

```bash
-H 'anthropic-version: 2026-10-21' \
-H 'anthropic-beta: managed-agents-2026-04-01' \
-H "Authorization: Bearer $(gcloud auth application-default print-access-token)" \
```

Project, workspace and vault are all named in the URL:

```
https://claude.googleapis.com/v1/projects/$ANTHROPIC_GOOGLE_CLOUD_PROJECT/locations/global/workspaces/$ANTHROPIC_GOOGLE_CLOUD_WORKSPACE_ID/invoke/v1/vaults/$VAULT_ID
```

That address is the Update a Vault endpoint on Google Cloud (Anthropic managed).